A marketing agency is moving its staff from a third-party (3P) provider to Claude.ai accounts. The MDM profile for Claude Desktop still names the old connection, and Gwen, the agency's part-time administrator, wants everyone sent to Claude.ai sign-in today without people adding setups of their own.

Setting `deploymentMode` to `1p` does it. The key is available since version 4.16336.0 and is set only in an MDM profile or the local configuration file.

```json
{ "deploymentMode": "1p" }
```

With `1p`, Claude Desktop always uses Claude.ai sign-in, even where a connection is named, so the leftover connection does not get in the way. The app offers no Claude API account sign-in and no setup of the user's own. In an MDM profile, `1p` also blocks a move to an Admin Console organization.

The value `any` would not help Gwen, since it is the same as leaving the key unset.